The deploy pipeline for a podcast-editing service has two steps. The first publishes the team's packaged show-notes guidance, and the second defines the agent that uses it. The engineer writing raw HTTP calls wants to know which headers each step needs, and assumes they match.

They differ, because the steps call separate parts of Claude Platform. Publishing the guidance goes through the Skills API, which manages custom skill definitions (skills are reusable, filesystem-based expertise for an agent). The Skills API is out of beta and needs no beta header. Defining the agent is Claude Managed Agents agent creation, which uses `managed-agents-2026-04-01`.

So the engineer sends the first step without a beta header and includes `managed-agents-2026-04-01` on the second. The link between them is the skill ID from the Skills API, which goes into the agent's `skills` array:

```json
{ "type": "custom", "skill_id": "skill_abc123", "version": "latest" }
```